A researcher who wants structured training in working fluently with AI, and who has roughly three hours to spend, can get it from a 40-lesson program on Claude Academy. Anyone hoping for a badge should know that none is awarded on completion. The program is in beta and is titled AI Fluency for Scientists.